After turning on prompt caching for a gardening-advice app, its developer began sketching a hand-kept lookup table to pair each spending line with a token counter. She wanted the price she really paid for cached reads compared with ordinary input.

No such table is needed with the Usage and Cost Analytics API. When `GET /v1/organizations/analytics/cost` is grouped with `group_by[]=token_type`, each `token_type` value is the name of the matching field in the response of `GET /v1/organizations/analytics/usage`. Those usage fields include `uncached_input_tokens`, `cache_read_input_tokens` and `output_tokens`.

Her script can read a cost row's `token_type`, look up the `/usage` field with that name, and divide the `amount` (in cents) by the count. Both reads should cover the same date range and be grouped by `model` and `service_tier`, so the rows being joined describe the same traffic.